Financial analyst Keiko installed her team's plugin, a package that customizes Claude with one install. A teammate described how Claude hands part of the quarterly analysis to a helper included in it. In Claude chat, Keiko gets the team's format and the data connection, but she never sees that handoff.

The helper is an agent, a plugin component that Claude delegates parts of a task to, and where it runs depends on the app. In chat, she can use a plugin's skills (written instructions), commands (run by name), and connectors (links to external services). Cowork and Claude Code support those and also run the plugin's agents.

To use the agent, Keiko moves the work to a Cowork task or to Claude Code. A plugin on her account loads in Cowork tasks, and Claude Code picks it up when she signs in with the same account.